# Timeline: three turns of one conversation under client-side fallback

This timeline follows a single chat in a Python app that uses client-side fallback, the beta Claude SDK middleware that retries refused requests on models that the developer lists. The app chose it to pick its own fallback model and to keep each chat on whichever model answered.

```python
from anthropic import Anthropic, BetaFallbackState, BetaRefusalFallbackMiddleware

client = Anthropic(
    middleware=[BetaRefusalFallbackMiddleware([{"model": "claude-opus-4-8"}])],
)
state = BetaFallbackState()  # created once, for this conversation only

def turn(messages):
    with state:
        return client.beta.messages.create(
            model="claude-opus-5-5",
            max_tokens=1024,
            messages=messages,
        )
```

**Turn 1.** Suppose `claude-opus-5-5` answers. No retry occurs, and `response.model` names the model that was requested.

**Turn 2.** Now suppose `claude-opus-5-5` refuses. The middleware sends the original request to the next model on the list, `claude-opus-4-8`, which answers. The call still said `model="claude-opus-5-5"`, yet the response names `claude-opus-4-8`, and a `fallback` block marks the handover, as it would with server-side fallback. The state object records the model that took over.

**Turn 3.** The same `state` wraps this request too, so the model that declined is skipped and the conversation stays with `claude-opus-4-8`.

**An alternative turn 2.** Had `claude-opus-4-8` declined as well, the one-entry list would have been exhausted. The function would then return the final refusal as an ordinary response instead of raising an error.

Turn 3 depends on two habits: one `BetaFallbackState` for each conversation, and that object passed with every request of the conversation. In Python, passing it means placing the call inside `with state:`.